`version = "~> 0.3.0"` is an example of the constraint that the root module places on the Anthropic Terraform provider. Replace it with the newest minor version listed on the Terraform Registry. The provider is in beta and can make breaking changes. Alongside this entry, commit `.terraform.lock.hcl`.

```hcl
terraform {
  required_providers {
    anthropic = {
      source  = "anthropics/anthropic"
      version = "~> 0.3.0" # replace with the newest minor version on the Registry
    }
  }
}
```